Every time a property manager's maintenance-dispatch agent is restarted, its container vanishes ten seconds after the stop request, often while a tool is still running. The team's Python code already cancels on the stop signal, so the cutoff is coming from elsewhere.

Docker is the cause: by default it follows the stop signal with SIGKILL after 10 seconds. A self-hosted worker for Claude Managed Agents (beta), the process that runs sessions on your infrastructure, needs time to end an in-flight tool call and upload changed files to a memory store. For a Python worker, allow 210 seconds:

```bash
docker run --stop-timeout 210 dispatch-worker
```

Workers other than Python use `--stop-timeout 60`. If the team moves to an orchestrator, it sets the termination grace period to the same number of seconds, which is 210 for this Python worker.